A contractor named Tobias was given the IDs of twelve Anthropic Workspaces and asked to pull their details into Terraform. He got eleven entries back and wants to know where the twelfth went.

He used the `ids` argument of the `anthropic_workspaces` data source in the Anthropic Terraform provider. It is a List of String that limits results to Workspaces with those IDs, at most 100 of them. Naming an ID does not guarantee a result, however. `include_archived` and `include_default` still apply, so an archived Workspace or the organization's default Workspace appears only if those settings allow it. IDs of Workspaces the caller can't list are left out. An empty list matches nothing.

```hcl
data "anthropic_workspaces" "chosen" {
  ids              = var.workspace_ids
  include_archived = true
  include_default  = true
}
```

If one is still missing, Tobias should check whether his credentials can list it.